**Q: I installed the client certificate in the OS store and as PEM files, but Claude Desktop on 3P doesn't seem to send it to our mutual TLS gateway. What am I missing, and how do I check each copy?**

Claude Desktop on third-party (3P) presents the certificate only after you apply the gateway's address. Configure the app for an API key, a helper, or single sign-on, then click **Apply Changes** and **Save & Restart**. If the app was already configured, quit and reopen it. The two copies need separate checks. **Test connection** in the configuration window checks the certificate in the operating system's store. For the PEM files, send a message in the Claude tab and in the Code tab, and confirm that Claude replies.